On a timeout or a 5xx response, Delete project should be repeated with backoff. The rule covers Compliance API calls that Claude Enterprise organizations make against a project in claude.ai's new projects experience. It has one exception, which is checked first: a response carrying the `x-should-retry: false` header must not be retried. A 503 with no error code can come after some sessions were already deleted, and those stay deleted.